**Q: Just curious: what does Claude actually reason about before it fires off a Wolfram Alpha query in that cookbook example?**

It checks two things. The example runs in the Claude Cookbook recipe "Using the Wolfram Alpha LLM API as a tool with Claude" (April 3, 2024, Anthropic Python SDK, model set to `claude-haiku-5-5`) show this reasoning as text inside `<thinking>` tags, ahead of the tool call.

First, Claude explained why `wolfram_alpha` suited the question. The square root of 1764 was a mathematical calculation, and the Earth–Mars distance was scientific data that the tool could provide.

Second, it checked whether the user's request was enough to fill `search_query`, the tool's single required parameter. In both runs it concluded that the request supplied the value, "square root of 1764" in one case and the full question in the other, and it went on to call the tool.